**Showing the poster without showing the chat**

A freelance musician on Claude Pro designed a tour poster with Claude. He wants fans to see it, but the conversation behind it is full of half-formed ideas and fee haggling, so he has been sending screenshots.

His poster is an artifact, an output created with Claude that opens beside the conversation. On Pro and Max plans, he chooses between keeping an artifact to himself and sharing it with anyone who has the link. He can also publish a design or a deck as a public artifact. Only the artifact becomes public, and his conversation stays private. Sharing is changed on desktop or web.

His drummer, who is on the Free plan, has other options: she can copy her work, download it or publish it so that anyone with the link can view it.